The "ideation ecosystem" is the term Pressmaster CEO Raoul Plickat uses for a background layer of the Pressmaster platform that Claude drives. It combines audience intelligence, real-time trends and each user's accumulated knowledge. Anthropic's case study explains that whenever a user interacts with the platform, an agent is triggered to reason across those signals. The agent surfaces content ideas aligned with where that specific person would naturally take the conversation.